Reading a transcript from an agent on Claude Haiku 5.5, you might see a `tool_use` block for a test run, followed immediately by a `tool_result` with `status: "running"` that the app sent as it launched the tests. More exchanges come next, such as other tool calls or a reply to the user. Further down, a second `tool_result` for that same call holds the test output, and Claude's answer follows it. That ordering is the signature of async tools, which the Messages API supports on select models.